# Briefing: auditing an IP portfolio with the ip-legal plugin

**Tool.** The portfolio skill belongs to the `ip-legal` (IP Counsel) plugin in Anthropic's claude-for-legal GitHub repository. It tracks registrations, renewals, maintenance fees and use declarations in a register of assets, and prosecution and clearance work hand off to it. Alongside checking what is renewing, adding or updating assets and recording maintenance filings, it audits the register for gaps, lapses and use-in-commerce questions.

**What the audit covers.** The command is:

```
/ip-legal:portfolio --audit
```

It is a broader health check with six subjects:

1. Deadline hygiene
2. Registration gaps
3. Use-in-commerce questions on marks approaching a §8 filing, the US Declaration of Use
4. Owner inconsistencies
5. The expiration horizon
6. Unwatched marks

**Where the data comes from.** A user can paste a docket or upload a spreadsheet, but the skill says it works much better when an IP management system is connected via MCP. It lists Anaqua, Clarivate IPfolio, AppColl, Patrix, Alt Legal and FoundationIP, and notes that a connection supplies the full docket, maintenance fee schedules and incoming correspondence. With an empty register and a connected system, the skill offers to pull the portfolio and initialise the register. Connecting to the USPTO directly by customer number is not currently available as an MCP and appears on the wish list in `CONNECTORS.md`.

**Limit on authority.** For a team using Anaqua, CPA Global, Clarivate, Alt Legal or a similar system, the skill holds that system's docket to be authoritative, and the tracker organizes and surfaces its data without replacing it. Unless that system is sync-integrated, Claude is told not to let the user regard the register as the system of record.